**On Linux, trying to restart a stalled Claude Code background service, and the stop command says `was not sent SIGKILL`. Steps?**

That message appears on macOS and Linux and means the old process wasn't stopped. First run the stop command again. If the process remains, inspect it:

```bash
claude daemon stop --any --keep-workers
ps -ww -o args= -p <pid>
```

Claude Code started with `daemon` is a supervisor, the service behind agent view (research preview), and only in that case should you run `kill -9 <pid>`. Leave anything else alone. Then run `claude agents`; if it can't start a supervisor, delete `~/.claude/daemon.lock`.